The content-creation skill of Anthropic's marketing plugin, published in the knowledge-work-plugins GitHub repository, recommends structuring content for featured snippets in search results. It names three formats for doing so: definition paragraphs, numbered lists and tables. The recommendation is one of the skill's four points on integrating content with SEO, alongside comprehensive topic coverage, answering related questions and refreshing high-performing content.